**Code review: shared cURL headers for an EFS storage setup script**

A pull request adds a shell script that uses cURL and the Admin API to set up customer-owned storage on Google Cloud Storage. Customer-owned storage is the Enterprise Frontier Safeguards (EFS, beta) option that keeps Sealed Safety Data in your own bucket. The script defines its headers once:

```bash
HEADERS=(
  -H "authorization: Bearer $ANTHROPIC_API_KEY"
  -H "anthropic-version: 2026-10-21"
  -H "anthropic-beta: efs-2026-10-01"
)
```

**Blocking: wrong credential.** These requests take an access token with the `org:admin` scope, belonging to an account with the admin role. Keep the `authorization: Bearer` header, but fill it from `$ANTHROPIC_AUTH_TOKEN`:

```bash
HEADERS=(
  -H "authorization: Bearer $ANTHROPIC_AUTH_TOKEN"
  -H "anthropic-version: 2026-10-21"
  -H "anthropic-beta: efs-2026-10-01"
)
```

**Approved: version and beta.** Both values are correct, and sharing them works because each cURL request in this setup sends the two headers.

**Blocking: 401 handling.** The author describes retrying on a 401 with the same array. The token is short-lived, and a 401 calls for a new one. Because the shell expands the variable when the array is defined, rebuild `HEADERS` after you update `ANTHROPIC_AUTH_TOKEN`.

**Note for the planned move to `ant`.** The CLI reads the token from the same variable, but `ANTHROPIC_API_KEY` has to be unset first. On a refusal, `ant` prints the full response body, so keep that output in the script's log and search it for `error.details.error_code`.